For Claude Managed Agents, the IP allowlist (beta) of a Claude Platform organization covers requests to five groups of endpoints: Agents, Sessions, Environments, Vaults, and Memory stores. It applies with an API key or a Workload Identity Federation token. Its reach stops at those endpoints: the agents themselves aren't covered, and no networking in the Claude Managed Agents runtime is subject to the list.